**I never set a permission policy on my tools. A teammate says the server screens calls anyway. True? If not, how do I enable that?**

In the Claude API, it doesn't. The screening your teammate means is the `auto` policy of Claude Managed Agents (beta), and no toolset uses it by default there: the agent toolset and custom tools default to `always_allow`, and MCP toolsets default to `always_ask`. Amazon Bedrock differs, because an agent or MCP toolset sent without a policy gets `auto`, or `always_ask` where `auto` isn't available.

To opt in, set `permission_policy` to `{"type": "auto"}` in one of three places:

- a toolset's `default_config`, for the whole toolset
- an entry in the toolset's `configs` array, for one tool
- a custom tool's definition

Both the agent toolset and MCP toolsets accept the value.